A freelance illustrator in Ohio already pays for Claude Pro and keeps a tight monthly budget. She would like Claude to read her medical history directly, but she assumes this means another subscription.

It does not. The HealthEx connector, which brings a person's records from their care providers into Claude, is available at no additional charge to Claude Pro, Max, and Ultra users in the United States. Her plan and location both qualify. The HealthEx service itself is currently free as well. HealthEx is a Patient-First Privacy platform that follows the HIPAA Privacy Rule and is SOC2 compliant.

To begin, she opens Settings > Connectors in Claude.ai or the Claude Desktop App, finds "HealthEx" and clicks "Connect".